**Which update type answers your question about a Claude organization setting?**

Changes to organization settings appear in the Claude API's `GET /v1/compliance/activities` response as `ClaudeOrganizationSettingsUpdated` activities. Inside each one, look through the `updates` array for the `type` that matches your question, then compare `previous_value` (before the change) with `current_value` (after it).

| Question | `type` to look for |
|---|---|
| Was the Files API turned on or off for the organization? | `files_api_enabled` |
| Was the Skills API turned on or off for the organization? | `skills_api_enabled` |
| Did the setting that allows members to create new API keys change? | `api_key_creation_enabled` |
| Did the password manager integration setting change? | `password_manager_integration_enabled` |
| Did the setting that lets members use Claude in Claude Academy change? | `claude_academy_inference_enabled` |
| Did Claude Science local work import change? | `claude_science_local_work_import_enabled` |

The last row needs a definition. It refers to the Claude Science setting under which members can access the projects, sessions, and artifacts that were previously saved on their computer under other sign-ins, and can add them to their account in the organization.

All six types share one value shape: `current_value` and `previous_value` are each an optional boolean or null. A move from `true` to `false` under `api_key_creation_enabled` therefore shows the key creation setting being switched off, and the same handling code can read a Claude Academy or password manager change.

When a matching update does not turn up on the first page, keep going. A page can hold fewer than `limit` activities while `has_more` is `true`, so continue paging until `has_more` is `false`.